The text editor tool on the Claude API has model-keyed versions: the model in the request decides which `type` to send. `text_editor_20250728` is for Claude 4 and later models, and `text_editor_20250124` is for earlier models. This differs from capability-keyed tools such as web search, where the choice follows the feature you want. The text editor is a client tool, so Anthropic defines its schema and your application executes the calls; neither version needs a beta header.